**Deleting a file on Claude Platform on AWS**

*Q: We use Claude Platform on AWS and I have AWS credentials in my shell. How do I turn those into a curl request that deletes a file?*

A: Sign the Delete File request with AWS SigV4 (the signing scheme that curl's `--aws-sigv4` option applies) and name your workspace in a header:

```bash
curl https://aws-external-anthropic.$AWS_REGION.api.aws/v1/files/$FILE_ID \
    -X DELETE \
    -H 'anthropic-version: 2026-10-21' \
    --aws-sigv4 "aws:amz:$AWS_REGION:aws-external-anthropic" \
    --user "$AWS_ACCESS_KEY_ID:$AWS_SECRET_ACCESS_KEY" \
    -H "x-amz-security-token: $AWS_SESSION_TOKEN" \
    -H "anthropic-workspace-id: $ANTHROPIC_AWS_WORKSPACE_ID"
```

Your region appears twice, once in the host name and once in the `--aws-sigv4` string. The access key ID and secret access key go in `--user`, joined by a colon. The session token travels in `x-amz-security-token`, and `anthropic-workspace-id` carries the workspace ID. `$FILE_ID` is the ID of the file to delete.